**Where does `resumption` belong in a batch payload?**

*Tried setting it once for the whole Claude Message Batch, next to my list of requests. Wrong spot?*

Yes. Resumable Messages (beta), which lets a paused turn be continued with a token, takes two settings in the Message Batches API, and they sit at different levels.

- **Per batch:** send the `resumption-2026-10-08` beta header every time you create a batch. SDK users call the beta batch methods.
- **Per request:** put the field inside the `params` of each request that you might want to resume.

```json
"params": {
  "model": "claude-opus-5-6",
  "max_tokens": 32768,
  "resumption": { "type": "enabled" }
}
```

That fragment leaves out the request's `messages`. Repeat the `resumption` line in every request that might need resuming.